**Questions and answers on Anthropic's Claude Cowork webinar for BDRs**

*What is the webinar called, and in what format is it offered?*
Its title is "Claude for Business Development Representatives", and Anthropic offers it on demand. BDR is the short form of business development representative.

*Whose workflows does it show?*
They belong to Anthropic's business development team, which runs them in Claude Cowork every week.

*Who presents it?*
Taylre Duarte, Head of Global Sales Development at Anthropic, presents it with John Albert, whose listed role is Sales Development at Anthropic.

*Does it help a viewer who has not yet set up Claude Cowork?*
Getting started is the first of its three learning topics. That part explains how to set up Claude Cowork with the connectors and skills required by business development workflows.

*What is built during the session?*
Two workflows are built live. One drafts inbox replies automatically, and the other sweeps accounts overnight for warm signals.

*Is the material limited to watching Anthropic's own setup?*
No. The third topic is how viewers can create a repeatable workflow for their own team. According to Anthropic, it shows how hours of account research done by hand can become an outreach-ready workflow, and a team can build that workflow with the same connectors and skills.